The head of customer support tooling at a software company wants one reusable package of billing and status lookups for Claude, created by a script rather than by hand. She only has a name and a one-line summary so far.

That is enough to create a Claude Tag bundle through the Claude Tag API, which is in beta for Claude Enterprise organizations. Send a `display_name`; `description` and `instructions` for Claude are optional:

```bash
curl -X POST \
  "https://api.anthropic.com/v1/organizations/claude_tag/bundles" \
  -H "content-type: application/json" \
  -H "x-api-key: $ANTHROPIC_API_KEY" \
  -H "anthropic-version: 2026-10-21" \
  -H "anthropic-beta: experimental-claude-tag-2026-10-21" \
  -d '{
    "display_name": "Support tools",
    "description": "Billing and status lookups for the support team"
  }'
```

The new bundle starts empty and applies nowhere. She still has to add credentials or domains to it and attach it to a Slack channel before Claude uses it.